A code base may have a syntax error or faulty logic, need better structure, readability or performance, lack docstrings, comments or a README file, or be short of unit tests. Each of these jobs has Claude examine files and then edit or add to them, with any tests drawn from its analysis of the implementation. On Claude Platform, all four are typical cases for the text editor tool.